**Keeping history reusable when someone uploads many files**

Ingrid's real-estate app lets agents drop dozens of listing documents into an ongoing chat with Claude. She wants the earlier conversation to remain cached when they do. The Messages API looks for cached text only among the last 20 content blocks, each document being one block, so a request adding 20 or more blocks breaks prompt caching.

The remedy is a second marker. Besides the top-level `cache_control` that turns on automatic caching, she adds `cache_control` to Claude's previous reply, so the API also checks from there. If that reply has 20 or more blocks by itself, such as a reply with many citations, the marker goes on the user's previous message instead.

If she uses the one-hour cache, she adds `"ttl": "1h"` to this extra `cache_control` too, because a one-hour marker has to come before any five-minute one.